# How to send subagent requests to a different model from a Claude Code mod

A Claude Code mod can choose the model for each individual request by handling `turn.step`, which fires right before Claude Code sends a request to the model. This JavaScript example routes subagents' requests to the `haiku` alias and leaves the main conversation untouched.

**1. Write the hook as an async generator.** `turn.step` streams its response, so declare the handler with `async function*` and forward the stream with `yield*`, which also gives back the finished result.

**2. Pick out the requests to change.** `e.agentId` is set when the request belongs to a subagent.

**3. Pass `next` a copy of the event with a new `model`.**

```javascript
on('turn.step', async function* ($, e, next) {
  if (!e.agentId) return yield* next(e)
  const result = yield* next({ ...e, model: 'haiku' })
  if (result.usage) $.ui.log('answered by ' + result.usage.model)
  return result
})
```

**4. Confirm which model answered.** `result.usage` includes the `model` that handled the request next to the token counts `input_tokens`, `output_tokens`, `cache_read_input_tokens` and `cache_creation_input_tokens`. The log line above uses it, guarded against results that report no usage.

**5. Check your Claude Code version if the request fails.** Before v2.1.309, an alias like `haiku` was sent exactly as written. If you get a model error with an alias, either update to Claude Code v2.1.309 or later or put a full model id in `model`.

The hook runs once per request, and a turn that calls tools makes several requests, so expect several log lines from one subagent turn.